`ending_date` sets the exclusive end of a date range on the Claude API's `GET /v1/organizations/analytics/connectors` (Get Connector Usage; Claude Enterprise plan, `read:analytics` scope). It is optional, takes a UTC date in YYYY-MM-DD format, and is valid only alongside `starting_date`, the range's inclusive start. It can be at most today and at most 366 days after `starting_date`. If omitted it defaults to today, resolved once when the first page is served and reused for the remaining pages.

```
GET /v1/organizations/analytics/connectors?starting_date=2026-06-01&ending_date=2026-07-01
```